**Design note: Claude Code keys that only an organization can set**

Claude Code reads settings from four kinds of file: user (`~/.claude/settings.json`), project (`.claude/settings.json`), local (`.claude/settings.local.json`) and managed settings, which an organization deploys. Some keys have managed settings as their only scope. An administrator planning a rollout has to place these centrally, because a developer's own files are not a valid location for them.

*Customization sources.* `strictPluginOnlyCustomization` blocks four kinds of customization when they come from user and project sources: skills, agents, hooks and MCP servers. Four sub-keys cover one type each: `strictPluginOnlyCustomization.skills`, `strictPluginOnlyCustomization.agents`, `strictPluginOnlyCustomization.hooks` and `strictPluginOnlyCustomization.mcp`. The parent and every sub-key are managed-only.

*Marketplaces.* `strictKnownMarketplaces` is an allowlist of the plugin marketplace sources that users can add and install from. It is managed-only too. The two controls answer separate questions: one concerns customizations defined in user and project sources, and the other concerns where plugins can be installed from.

*Remote hosts.* Desktop SSH has three related keys with different scopes. `sshHostAllowlist` limits the hosts that Desktop SSH sessions can reach, and only managed settings can hold it. `sshConfigs` adds SSH connections to the Desktop environment selector, and `sshHostCommands` adds connections whose host comes from a command. Those two are accepted in user or managed settings, so an administrator can ship connections and a developer can add more.

*Windows machines with WSL.* `wslInheritsWindowsSettings` has WSL read managed settings from the Windows policy chain. It suits an organization that delivers its Claude Code policy through Windows and wants WSL to use that policy. Like the allowlists above, it belongs in managed settings alone.